Which model should replace `claude-3-haiku-20240307` in code that calls the Claude API? That ID belongs to Claude Haiku 3, and it stopped producing responses on April 20, 2026, when the model was retired and every request to it began returning an error. The upgrade that Anthropic recommended alongside the retirement was Claude Haiku 4.5.